A tools engineer at a game studio saves JSON replies from many admin calls into one folder. To sort them, he guesses each record's kind from its file name, and the guesses break whenever someone renames a file.

For replies from the Claude API's Update Federation Rule endpoint (`POST /v1/organizations/federation_rules/{federation_rule_id}`), the record labels itself. The returned `FederationRule` object, an authorization rule binding an external OIDC identity to Anthropic, has a top-level `type` field. The example response sets it as follows, with other fields omitted:

```json
{
  "id": "fdrl_01SDCCSbTxrXDpWc1phhtcfK",
  "type": "federation_rule"
}
```

He should read the top-level field, because the nested `target` object has its own `type`, which is `"service_account"` in the same example. Calling the endpoint takes an OAuth access token with the `org:admin` scope; Admin API keys are not accepted.